**Q: Someone told me Claude Opus 5.5 only beat Opus 5 on BigFinance Bench when both were turned up to high effort. True?**

No. According to the customer quoted on Anthropic's Claude Platform page, Claude Opus 5.5 was at its lowest effort setting when it beat Opus 5 at high effort on that customer's BigFinance Bench. Effort is the Claude Platform setting that chooses how hard Claude works on a task. The customer reported that Claude Opus 5.5 achieved this with about 60% fewer output tokens. It also said the model's answers are shorter and better structured, and that its slides come out denser, "more in line with industry standards." The customer framed the result around financial firms needing "outputs that are consistently correct."